After the practice profile is written, the `cold-start-interview` skill of the litigation-legal plugin (anthropics/claude-for-legal) tells Claude to ask "Want to see what I can help with?" and, on a yes, to show a specific list of what the plugin does best. The skill says this single offer solves two problems: the cold-start problem, where the user doesn't know what to do first, and the value-prop problem, where they don't know what the plugin can do. The step is skipped when the user already named a concrete first task during the interview.